Four regional teams at a parcel-locker operator get the same message that the corporate proxy is ready, yet their installs of an MCP tunnel in Claude Enterprise are at different stages. Once the HTTP forward proxy is configured, each team takes the first case that applies:

1. **A failed setup:** Run setup again.
2. **A new install started with the steps to add a cluster or host:** Continue those steps from where they stopped.
3. **Any other new install:** Follow the Helm or Docker Compose setup from its start, or from where it stopped. That setup covers the rest, including revoking any setup token.
4. **A running stack:** Apply the change.

Cases 1 (as soon as setup passes) and 4 have more to do. They revoke any setup token, check the tunnel's certificate authorities (CAs) and run the tunnel client's `doctor` command to confirm that it uses the proxy.